`scale` and `better` are optional `Metric` fields in a hillclimb/v2 `state.json` whose defaults do not suit every grading criterion. `scale` is the upper bound of the raw scores; it defaults to 1 for `"binary"` and 10 for `"float"` or `"judge"`, so a bound such as 5 or 100 must be stated. `better` drives delta colouring and defaults to `"higher"`, so a criterion where smaller values are preferable needs `"lower"`.

```json
{ "id": "verbosity", "kind": "float", "scale": 5, "better": "lower" }
```